**After we book our token swaps in TRES Finance, the clearing account keeps showing a leftover amount instead of zero. Can the TRES plugin for Claude Code help with that?**

It has a skill aimed at that problem. The TRES Finance Plugin for Claude Code includes `tres-asc845-swap-reprice-skill`, which reprices swap transaction legs under ASC 845 (Nonmonetary Transactions) to ensure that clearing accounts net to zero. The leftover amount you describe is a clearing account residual, and fixing clearing account residuals is one of the requests that the skill's description says it is meant for. Asking to reprice swaps is another.